**Keeping sessions from reaching the Anthropic API around the proxy**

Sessions on a Claude Code self-hosted runner can contact the Anthropic API without the proxy whenever direct API access is open. That access has to be open for any runner that registers directly with Anthropic, so each such runner brings this path with it. Avoiding it is the reason to leave runners on the default and have them register through the self-hosted Agent Proxy wherever you can.